**Questions and answers: compliance credentials for Claude for Work and the Anthropic API**

*How many compliance credentials does Anthropic list for its commercial products?*
There are four entries for commercial products such as Claude for Work and the Anthropic API. One is SOC 2 Type I & Type II, two are the standards ISO 27001:2022 and ISO/IEC 42001:2023, and the remaining one is a HIPAA-ready configuration, for which a BAA is available.

*Does Anthropic have SOC 2 Type I or SOC 2 Type II?*
It has both. For Claude for Work, the Anthropic API and its other commercial products, Anthropic maintains SOC 2 in Type I and in Type II. The two types appear together as a single entry among the four credentials.

*Where can someone get copies of the compliance documentation?*
Copies are requested through Anthropic's Trust Portal.

*What else is the Trust Portal for?*
Besides taking requests for documentation, the Trust Portal is where Anthropic sends people who want more information about its compliance credentials than their names.

*Someone on Claude Pro asks whether these four credentials describe their plan. What is the accurate reply?*
The four credentials are listed for commercial products. Claude Pro is a consumer product, like Claude Free and Max, and the Claude Help Center covers consumer products separately, including when accounts on those plans use Claude Code.